A student working through a notebook clicks a link, hits a dead page and files a report. The maintainer who picks it up wants to invite a fix without obliging the student to write one. The `review-issue` command in Anthropic's claude-cookbooks GitHub repository (`.claude/commands/review-issue.md`), which has Claude draft issue replies, includes an example Bug Report Response for this:

```
Hi @username, thanks for the detailed report!

I can confirm the link is broken. Would you be open to submitting a PR to fix this? If so, please ensure you use [signed commits](https://docs.github.com/en/authentication/managing-commit-signature-verification/signing-commits).

If you'd prefer not to submit a PR, no worries - we'll get this fixed.
```

The template thanks the reporter, confirms the problem, asks for a pull request made with signed commits and links GitHub's documentation on them. Its last line says the maintainers will fix it if the reporter declines.